**The `run_tool` span for a local custom tool**

`run_tool <name>` is the OpenTelemetry span that the Claude Cookbook's Python example creates around a custom tool in a Claude Managed Agents session. When your own code runs a custom tool locally, the tool gets only the span you give it. Below, `tracer` is your OpenTelemetry tracer, `call` is the `agent.custom_tool_use` event, and `session` is the session object.

```python
with tracer.start_as_current_span(
    f"run_tool {call.name}",
    attributes={
        "gen_ai.operation.name": "execute_tool",
        "gen_ai.tool.name": call.name,
        "gen_ai.tool.call.id": call.id,
        "anthropic.session.id": session.id,
    },
):
    output = get_latest_version(**call.input)
```

The attributes copy the SDK's own tool-span convention, which is in beta and can change between versions.